**Lab session: one prompt, three streaming programs for the Claude API in Python**

In this lab you send the same request to Claude Opus 5.6 three times with the Anthropic Python SDK and compare the syntax. Assume that `client` is a synchronous client and `async_client` is an async one. Store the shared arguments once:

```python
args = dict(
    model="claude-opus-5-6",
    max_tokens=64000,
    messages=[{"role": "user", "content": "Describe a lighthouse at dawn"}],
)
```

**Step 1: live text.** Open the recommended helper, `messages.stream()`, in a `with` block and print each piece from `text_stream`. Use `end=""` and `flush=True` so that the pieces appear on screen as continuous text while Claude generates them.

```python
with client.messages.stream(**args) as stream:
    for text in stream.text_stream:
        print(text, end="", flush=True)
```

**Step 2: the async version.** Reuse `args` untouched, because async streaming accepts the same arguments. Swap the client, then put `async` in front of `with` and `for`.

```python
async def run():
    async with async_client.messages.stream(**args) as stream:
        async for text in stream.text_stream:
            print(text, end="", flush=True)
```

**Step 3: raw events.** Pass `stream=True` to `messages.create()`. Notice that the context manager disappears and the `for` statement takes the call directly.

```python
for event in client.messages.create(**args, stream=True):
    print(event.type)
```

**Compare.** Steps 1 and 2 use the helper, which accumulates state while the response streams. Step 3 uses the low-level form, which gives only the raw event iterator in exchange for lower memory use. Its output is a list of event types, not the lighthouse description, and no final message is accumulated for you.